If a harness flags quiet steps even when Claude Fable 5.2 wrote an update between tool calls, the `display` setting is the thing to check. With `"omitted"`, all `thinking` blocks come back without text, so those updates go unseen. Switching to `"summarized"` or to `"updates"` (beta) makes counting possible. A step then qualifies as silent when it calls tools but offers neither a `text` block nor a non-empty `thinking` block.